Which score leads the report when a Claude-powered app is hill-climbed on an eval with several metrics depends on kind and order. A `binary`-kind metric wins, and the earliest one listed is chosen. Without any binary entry, the first item in the list, `metrics[0]`, takes the headline. In the example below that is `quality`. The ordering is set in the `metrics` field of `_state.json`.

```json
"metrics": [
  {"id": "quality",   "kind": "judge"},
  {"id": "verbosity", "kind": "float", "better": "lower"}
]
```